`inferenceFoundryClientId` is a string key in Claude Desktop on 3P (third-party), available since version 1.9255.0 and labeled "Entra ID client ID" in the app. It holds the application (client) ID of the Entra ID app registration used for Azure AI Foundry. Device-code sign-in, where the user is shown a code to enter at microsoft.com/devicelogin, requires that app registration to allow public client flows.